When a conversation with Claude belongs with the work in one of a user's private projects, the user can now relocate it there. The Claude changelog frames this around ownership on both sides: the chats are the user's own, and so are the private projects receiving them. This ability to move chats into private projects is a beta for subscribers on the Pro, Max, and Ultra plans.